**Q: Where does the StockPilot repo keep the legacy tools, the skills, the graders and the inventory data?**

All four have their own place in the `agent-decomposition/` folder of anthropics/cwc-workshops, which holds the StockPilot workshop. The 12 legacy tools are in `agents/sandbox_tools.py`, which is uploaded as `./tools.py` in the agent's sandbox. The 5 skill files, 400 lines in total, are in `.claude/skills/`. The `evals/` directory has the 12 tasks, the graders and the CLI. Simulated inventory CSVs sit in `data/`, and this command regenerates them:

```bash
uv run seed
```